Access to the complete, word-for-word reasoning behind a Claude response begins with an email to Anthropic sales at sales@anthropic.com. Needing it is rare, since the Claude API's thinking blocks already give a summary that holds the key ideas. The request goes to sales because the API offers no self-serve option: raw thinking is not returned under any value of the thinking `display` setting.